Deshawn, an office manager at a dental practice, has picked up Claude in fragments from coworkers. One showed him a handy way to phrase requests, another mentioned projects, and a third talked about connecting tools. He has no sense of how the pieces relate and would like to learn them in order.

Claude 101 on Claude Academy is built for this. It teaches how to use Claude for everyday work, beginning with a first conversation and effective prompting. From there it extends to projects, artifacts, skills, and connected tools, which covers the features that his coworkers mentioned in passing. Deshawn can find Claude 101 in the "Start here" group on Claude Academy's page for Claude, at academy.claude.com/products/claude.